**Q: Auto mode in Claude Code refused to run a command and printed "Auto mode could not evaluate this action and is blocking it for safety". What kind of error is this?**

Claude Code's error reference classes it as a server error. It is one of several messages reporting a failure of the safety check that auto mode applies to an action. Others in the same category are:

- `<model> is temporarily unavailable, so auto mode cannot determine the safety of...`
- `Not run · auto mode's check had no usable answer`
- `The action didn't run because the conversation is too long for auto mode's safety check`

The `<model>` placeholder stands for the model name in the real message. Recovery guidance for these is under server errors at code.claude.com/docs/en/errors.